Bartholomew has been copying Claude for Government numbers off the screen into a spreadsheet for his agency's finance team. The **Analytics** page in the tenant admin portal (in beta) can export them instead. He loads the days and organizations to cover, clicks **Download CSV**, and picks a file:

* **Totals**: one line for all selected organizations together.
* **By organization**: one line per selected organization, including those with no usage.
* **By organization, product, and model**: a line for each organization, product, and model that had usage.
* **By billing account**: a line per billing account with a selected organization, offered if the tenant's organizations use more than one billing account.
* **This table**: the loaded table, up to 50,000 rows, for ranges of up to 31 days; it isn't offered when the table has one row per organization.

Finance wants every department listed, so he chooses **By organization**.